Tomasz, a freelance developer, has agreed to build a meeting bot for a client and is about to order a fresh server. Before he does, he wants a checklist of what the machine and his Zoom account must have.

The Linux guide in the Zoom plugin for Claude lists the prerequisites for the Zoom Meeting SDK for Linux. He needs a Zoom app with Meeting SDK credentials, which are a Client ID and Secret. For the environment, the guide recommends Docker, or else a Linux environment on Ubuntu 22+ or CentOS 8/9. The SDK is C++, so he needs a C++ development toolchain: cmake, gcc and g++. Three libraries complete the list: GLib 2.0, libcurl and pthread.

The application authenticates with a JWT token. For help generating that token, the guide points to the plugin's zoom-oauth skill.